Opening Claude for M365 on a second device does not bring along past chats, uploaded skills, or connector registrations, because none of them sync and no server holds a backup. Local storage does not mean the content never leaves: whenever Claude uses chat history or a skill, those contents go to the model endpoint configured for the deployment. One kind of item lives elsewhere. When the add-in is connected to claude.ai with a Claude account, a user can place a skill in that account rather than in `claude-local-skills` by choosing **Save to claude.ai**.